**Why would my OpenTelemetry collector need CORS for Claude for M365? I thought Anthropic's servers sent the data.**

The export comes from each user's browser. The add-in's task pane at `https://pivot.claude.ai` posts straight to your collector, which makes every export a cross-origin request. Your endpoint must answer the `OPTIONS` preflight with `Access-Control-Allow-Origin` covering `https://pivot.claude.ai`, and with `Access-Control-Allow-Headers` covering `Content-Type` plus any headers you configure. With an `Authorization` header configured, the preflight response could include:

```
Access-Control-Allow-Origin: https://pivot.claude.ai
Access-Control-Allow-Headers: Content-Type, Authorization
```

The `POST` response must return the same `Access-Control-Allow-Origin` header too, so answering only the preflight is not enough.